An agent whose tool calls carry large parameters may find that clearing results is not enough, because the Claude API's tool result clearing touches only results by default. The parameters of each call stay in the history. To have the API clear both the results and the tool use parameters, a developer sets `clear_tool_inputs` to `true` on the `clear_tool_uses_20250919` strategy, which is part of the context editing beta.